A custom T-shirt printer already has a pricing service, but chat customers who ask "how much for my team?" wait for a salesperson to gather quantities and colors and type them in.

Tool use on Claude Platform, in which Claude requests a call to an external API, fits this step. Anthropic's car insurance support example shows the flow for quote generation:

1. Claude asks questions to determine quote eligibility, adapting them to the customer's responses.
2. Claude sends a request to use the quote generation API tool along with the information collected.
3. Claude receives the tool's response, synthesizes it into a natural reply, and presents the quote.

The printer's developer offers the pricing service as the quote tool. The price comes from that service, while Claude handles the questions and the wording of the final answer.